**Why a finished prompt gets a small app around it**

Static product text, sample interactions and guardrails may all be written, and it can still be unclear how well the resulting Claude support prompt performs. That is difficult to judge without two things: a deployment in a test production setting and a run of evaluations. Anthropic's customer support agent guide handles the deployment with a compact Python application that combines the prompt, the Anthropic SDK for API calls, and a chat interface made with Streamlit.